After an administrator enables search in Claude for Government, members approve each search, because Require approval for each search remains on. Enabling it takes three actions on the Config page: switch the setting on, save, and acknowledge how search works. Until that is done the feature is off, which is its default. The setting sits under Integrations and is named Web search.